The `thread` parameter and the `message-threads-2026-08-12` beta header are the two things developers add to use message threads in their own API requests. Message threads are a public beta feature that Anthropic announced on November 2, 2026. Once a first request with the full conversation has started a thread, each later request sends only the new messages and the previous response's ID.

Parameter:

```
thread
```

Beta header:

```
message-threads-2026-08-12
```